Suppose a repository's project settings try to disable an admin-required sandbox, broaden it, swap the proxy that sits behind a managed deny list, add entries to a strict allowlist, or restore access to reads that managed settings deny. None of these take effect as of the September 29, 2026 release. Claude Code 2.1.285 made that change to how it handles sandbox settings.